**Two custom headers, one environment variable. What's the separator for `ant`?**

A newline. The `ant` CLI for the Claude API reads `ANTHROPIC_CUSTOM_HEADERS` and expects each header written as `Name: value` on its own line, so the quoted value spans several lines:

```bash
ANTHROPIC_CUSTOM_HEADERS="X-Team: docs
X-Environment: staging" ant models list
```

That request carries both `X-Team` and `X-Environment`. You need the latest version of `ant` to use the variable. Think before you `export` it: other programs in the same terminal that read the variable will send those headers too, including Claude Code and programs built on the SDK. On Claude Models on Google Cloud (Anthropic managed), the CLI ignores the variable.